Someone looking for an interactive guide to making a skill can turn to the Claude support article "How to create a skill with Claude through conversation." For a user guide on working with Skills, the packaged instructions, code and resources that give Claude specialized capabilities, the matching article is "Teach Claude your way of working using Skills." These two support.claude.com articles are the ones named under Support Articles in the resources of the Claude Skills Cookbook README, part of the `anthropics/claude-cookbooks` GitHub repository.